**I'm skimming the Code w/ Claude 2026 sessions. What's "The expanding toolkit" supposed to cover?**

"The expanding toolkit" is a session of Code w/ Claude 2026, and its description lays out three things it does. It walks through capabilities that have moved into the model itself, having previously needed heavy scaffolding built around the model. It then shows what changed between model generations. Finally, it demonstrates how those capabilities combine into agents that, in the description's words, "finish work instead of just starting it." The description lists reliable tool use, context management, writing and running code, and computer use among the capabilities the session goes through.